**Our VM's SWA token directory vanished after a reboot. I created it by hand under tmpfs. What's the proper setup?**

A reboot wipes tmpfs, so a directory made once by hand won't survive. Keep tmpfs for `cert_dir` (the spiffe-helper output directory, `/run/swa-agent/anthropic`), since it keeps the token off disk, and have the service create the directory at startup.

On VMs and bare metal with Idira Secure Workload Access (SWA), run `spiffe-helper -config helper.conf` as a system service under the same user as your workload. With systemd, set:

```text
RuntimeDirectory=swa-agent/anthropic
RuntimeDirectoryMode=0700
```

spiffe-helper then has somewhere to write the JWT-SVID, the identity token that the workload exchanges for Claude API access through Workload Identity Federation.